**Q: My MCP server has a tool that runs for a long time. Is there any way to show the user what it's doing before it finishes?**

Yes. The Model Context Protocol (MCP) has logging notifications and progress notifications for this purpose. While a long-running tool operation is still executing, the MCP server can send log messages and progress updates to the client, and the client can turn them into real-time feedback for the person waiting. That feedback can take the form of progress bars, short status messages, or detailed logs of each stage. Both kinds of notification are simple to implement, and they let users follow what is happening behind the scenes during the operation instead of wondering whether something has broken.